Nadia's platform team lets its agent open skill files like any other file. Now her product manager asks which skills people use most, and she can't tell skill loads apart from ordinary reads. She would also like to ask the user before certain skills load.

A dedicated activation tool for Agent Skills, such as `activate_skill`, offers control that raw file reads lack. It can decide what content comes back, stripping or preserving the YAML frontmatter at the top of `SKILL.md`. It can wrap the content in structured tags so it is identifiable during context management. It can list bundled resources such as `references/*` alongside the instructions, enforce permissions or prompt for user consent, and track activation for analytics. The tool is optional for Nadia because her model has file access, but the last two abilities answer both of her needs.